# Design Note: What the MCP Inspector Hides and What Stays Reachable

The MCP Inspector (v2) handles real credentials while talking to untrusted servers. Several of its measures reduce accidental exposure without making a value unreachable.

**Network tab.** The web client's log keeps values exactly as sent. Credential headers and bodies are displayed as `••••••••`, and a **Reveal** toggle uncovers them. This is masking, not removal. A separate limit protects memory: the log caps the body it records for a streamed response, so an endless stream cannot exhaust the web backend. Other server-sized work is bounded in the same spirit. The content viewer leaves payloads over 256 KiB unformatted, and schema patterns go through a linear-time matcher whose per-pattern and per-schema limits, once exceeded, produce an "unverified" report.

**Imported secrets.** On import from a Server Card or a pasted `server.json`, a header or URL variable that the remote declares secret becomes a masked field and stays masked in the URL and header preview. The CLI masks a card-declared secret, wherever it sits in the URL, in `--server-card` input errors and in the error envelope of any later failure. The output of a successful method is not masked.

**Environment of stdio servers.** A stdio server is a process that the Inspector starts locally, and it does not inherit the Inspector's environment. On macOS and Linux it receives `HOME`, `LOGNAME`, `PATH`, `SHELL`, `TERM` and `USER`, plus its configured `env:`. The encryption key in `MCP_INSPECTOR_SECRET_KEY` is therefore not handed over directly. The allowlist is hygiene rather than isolation, because the process has your user's privileges. It can open `secrets.json` (the file store used without an OS keychain), read `oauth.json` and your catalog, and usually read the Inspector's environment through `/proc/<pid>/environ`.